**Design note: monitoring sandbox status across Claude Desktop SSH hosts**

Starting with version 2.26454.0, Claude Desktop asks Claude Code, which runs on the host in an SSH remote session, whether the policy's sandbox is turned on and running. An unconfirmed sandbox only warns: the session proceeds and shell commands can run unsandboxed, unless you refuse sessions on hosts where it can't start or require it in the host's settings.

**Watch collector events, since on-screen messages miss cases.**

- The `reason` `unknown` shows no message. Claude Code gave no answer that Claude Desktop can read.
- From 3.6556.1, a session displaying the `overridden` message or the separate policy message withholds the other until the first stops applying. The withheld check's event still reaches the collector, and the **Sandbox** row of `/status` stays informative.
- From 20.24353.0, host managed settings that turn the sandbox off produce neither a sandbox message nor a **Sandbox** row, but the `overridden` event arrives. Such settings need `parentSettingsBehavior` set to `"merge"`, or they replace the whole policy and the policy message can still appear.

**Treat a good status as partial evidence.** It is Claude Code's self-report. Allowed folders aren't compared with the policy. Version 3.6556.1 or later flags `overridden` when the report lists allowed network hosts and omits one from the policy, but extra network hosts added by the remote host go unchecked.

**Host-defined sandboxes report less.** Where the policy has no sandbox and the host's managed settings turn one on, only `cannot_start` and `unsupported` are reported, with the usual messages, `/status` value, and event. The row appears only after a report, and fixes are checked in a new session.

For `unknown`, or for silence from a host-defined sandbox, have Claude run the two commands under "Check that sandboxing works" on that host.